**Q: Do environment metadata changes show up in the Claude Compliance API with the keys and values?**

A: The change shows up, but the keys and values do not. An `environment_updated` activity from `GET /v1/compliance/activities` reports it as a `metadata` entry in the `updates` array, and only the number of keys is recorded. `previous_num_keys` holds the count of metadata keys before the change, and `current_num_keys` holds the count afterward:

```json
{"type": "metadata", "previous_num_keys": 2, "current_num_keys": 3}
```

This example says the environment's metadata went from two keys to three. It doesn't say which key is new, and the `metadata` entry has no separate counts for added, removed or changed keys.